"Can you write something about our new scheduling feature?" is the entire request that Priya, a freelance writer, received from a client. She cannot start until she knows who the piece is for, what it should achieve and how the client will judge it finished.

The `content-brief-builder` skill, part of the Content Writer Skills - Automations.app plugin in the Claude marketplace, is made for this step. The plugin's listing describes it as turning a content request into a useful editorial brief, a planning document for the piece. The brief has six parts: audience, objective, constraints, source needs, conversion intent and measurable acceptance criteria. Audience and objective address her first two questions, and the acceptance criteria address the third. With the plugin added to Claude, Priya's starting material is the client's one-line request.